Each morning, the maintainer of a hiking-trail description generator logs into three servers and skims their logs to guess how far behind the agent is. One short script could do that job.

The agent runs on self-hosted Claude Managed Agents (beta), and the Anthropic Python SDK reads an environment's queue state in one call whose only argument is the environment ID:

```python
import os

import anthropic

client = anthropic.Anthropic()

stats = client.beta.environments.work.stats(os.environ["ANTHROPIC_ENVIRONMENT_ID"])
print(f"depth={stats.depth} pending={stats.pending}")
```

In the output, `depth` is the number of items waiting to be claimed, and `pending` is the number a worker has claimed but not yet acknowledged. She should run the script away from those servers with her organization API key, because `ANTHROPIC_API_KEY` on a worker host is exposed to agent tool calls.